**Q: Quick check: which Google Cloud endpoint types can serve Claude Sonnet 5.6?**

Global and multi-region endpoints. On Claude Models on Google Cloud (Google managed), Claude Sonnet 5.6 isn't served from regional endpoints, so a configuration that points at one has to change.

Review this setting if you're migrating from Claude Sonnet 4.6, Claude Sonnet 4.5, Claude Sonnet 4, or Claude Haiku 4.5. An application that reaches one of those models through a regional endpoint can't switch to Claude Sonnet 5.6 by changing the model alone. Move its requests to a global endpoint or a multi-region endpoint as part of the same update.